**Q: I've put my company and product details into my Claude support bot's prompt and added one sample conversation. I figure one is plenty for it to get the idea. Right?**

One falls short of what Anthropic recommends. For a customer support agent built on the Claude API, the advice is to add at least 4–5 sample "good" interactions once the static content (the fixed company and product information) is written. Their purpose is to guide how Claude responds to customers.

Anthropic's own Acme Insurance chatbot, written in Python, includes five, stored together in a string constant called `EXAMPLES`. Treat 4–5 as the minimum and add three or four more to the one you have.